Update Work Item is a beta endpoint of the Claude API that changes the metadata attached to a work item, which is a unit of work in a self-hosted environment. It is called as `POST /v1/environments/{environment_id}/work/{work_id}`. Both path parameters, `environment_id` and `work_id`, are strings. The update follows merge semantics: the metadata in the request is merged into what the work item already holds and does not replace it wholesale.

```
POST /v1/environments/{environment_id}/work/{work_id}
```